**Q: I've set up a few MCP servers before, and I like running them on my own machine over stdio. I'm assuming the Harness one lets me do that too. Am I right, and is there a packaged option as well?**

Yes on both counts. The Harness MCP Server, which connects AI agents to Harness and is listed in the Claude plugin marketplace, supports local stdio usage, where stdio stands for standard input and output. For packaging, its listing says the server can be bundled as an MCPB extension, and that this extension is Node-based. Those are the two options that the listing names: local use over stdio, and a Node-based MCPB extension bundle.